"Think more ambitiously: level up your ideas" is lesson 32 of the Claude Academy course AI Fluency for Scientists (beta) and takes 2 minutes. It teaches that AI can make an idea more ambitious, not only carry it out faster. Its key takeaway begins from the point that when AI makes the work faster, doing the same project sooner is only one option.